**What the template pattern does in Skill authoring**

Among the common patterns for Agent Skills on Claude Platform, the template pattern handles output format. The Skill, a set of instructions Claude loads when relevant, includes a skeleton of the desired result. An analysis report, for example, might be laid out with a title, an executive summary, key findings and recommendations. The author then decides how strictly Claude should hold to the skeleton, matching strictness to the need: exact adherence for strict requirements such as API responses or data formats, or a sensible default when adaptation is useful.